**Is there a command in Anthropic's Data Analyst plugin that turns a plain-English request into SQL?**

Yes. The Data Analyst plugin in Anthropic's GitHub repository anthropics/knowledge-work-plugins includes a skill named `write-query`. You describe the data you need in ordinary language, and the skill has Claude write a SQL query from that description, optimized for your specific SQL dialect and following best practices. The invocation takes the description as its argument:

```
/write-query <description of what data you need>
```

One of the skill's own examples shows a simple aggregation:

```
/write-query Count of orders by status for the last 30 days
```